A logistics engineer named Farah has a booking action that takes a pickup address and a delivery address with the same shape. Assuming that tool definitions allow only a flat list of fields, she pasted the address structure twice and wrote the remaining rules out in prose. The Model Context Protocol (MCP) 2026-07-28 schema is more generous. A `Tool` declares its parameters in `inputSchema`, which must have `type: "object"` at the root, and any JSON Schema 2020-12 keyword may sit beside it. Reference keywords (`$ref`, `$defs`, `$anchor`) let her define the address once. Conditional keywords (`if`/`then`/`else`), composition keywords (`oneOf`, `anyOf`, `allOf`, `not`) and other standard validation or annotation keywords are allowed too. If she uses composition, she should declare `properties` at the root and limit the branches to presence assertions such as `required`, since type constraints inside a non-matching `oneOf` branch go unenforced.